**Q: Does `ant auth login` want a password typed into the terminal? And will it make me choose an organization if I only have one?**

The sign-in happens in your browser. Running the command, which belongs to Anthropic's `ant` CLI, opens the browser for you:

```bash
ant auth login
```

On your first sign-in there are up to two selections. The organization comes first, and you only select it when you're a member of more than one, so with a single organization that choice doesn't apply to you. The workspace selection follows. This browser sign-in is the recommended way to authenticate for local development with Claude Managed Agents (beta) on the Claude API.